**Q: I'm building on Managed Agents in C#, and a coworker needs batches in Ruby. Does the `/claude-api` skill in Claude Code cover either of those?**

It covers both. Claude Code 2.1.353 (December 18, 2026) improved the `/claude-api` skill with new guides:

- Managed Agents in C#
- batches and files in Ruby
- batches and files in Rust

Your C# work matches the first guide, and your coworker's Ruby batches match the second. The same release also improved the skill's code, so that it fits the current Anthropic SDKs and uses their built-in helpers. Use `claude --version` to confirm that your install has reached 2.1.353.